An engineer at an electronics retailer needs to match each card on screen to the call that produced it and learn whether that call succeeded. He is also testing the same agent on a second runtime, where the cards arrive all together at the end.

In anthropics/commerce-agents, `outcome_events` in `commerce_common/turn.py` handles the matching. It stamps each `ui` event, the event carrying one enriched component, with its call id as `stream_id`. It then follows that event with the `tool_result`, whose `status` is `ok`, `error`, or `blocked`.

The different timing is expected if his second runtime is an Agent SDK one. The Agent SDK runtimes run the same executor, but they return the payloads together in `result.ui` after the turn, so there he reads `result.ui` once the turn finishes.